Defining a tool, choosing among `tool_choice` options and handling the results that come back are the basics of Claude API tool use, found at `https://platform.claude.com/docs/en/agents-and-tools/tool-use/overview.md`. A developer who wants asynchronous calls stays in that folder. `make-tool-calls-async.md`, `manage-async-tool-calls.md` and `async-tool-loop.md` are there, as are `handle-async-tool-output-safely.md`, `async-tool-errors.md`, `async-tools-with-other-features.md` and `async-tools.md`. Together these seven pages document the feature that Claude Platform calls async tools.